The scope named `write:plugins` covers the change-making half of the Plugins API, which manages plugins (packages that extend Claude for members) in Claude Enterprise organizations. A key holding it may call all `POST` and `DELETE` endpoints and run marketplace validation, the check on marketplace content before it is connected. `GET` endpoints stay closed to it, because the scope grants no reads. Since an Enterprise Admin API key can carry several scopes at once, an integration that uploads a plugin and later fetches it back is given `read:plugins` alongside `write:plugins`.